**Q: Does Brex's AI only tell employees about a policy after they've broken it?**

No. Anthropic's customer case study describes contextual policy guidance, a Claude-powered Brex capability that gives employees relevant policy information before they spend rather than flagging violations after the fact. David Horn, who leads AI at Brex, explained the reasoning: "Let's be honest—almost no one reads their company's spend policy from cover to cover." He said Brex's goal is for employees to spend with confidence, knowing they are making appropriate business purchases "without needing to be a finance expert." The study says this proactive approach reduces policy violations while improving the employee experience.